Sharing a Zoom whiteboard project with new users, updating its collaborators and removing a collaborator from it are three APIs that the Zoom plugin for Claude (anthropics/knowledge-work-plugins) lists together in its classic OAuth scopes reference. They come under `whiteboard_project_collaborator:write` for a user and `whiteboard_project_collaborator:write:admin` for the account. An app that only looks up a project's collaborators calls Get collaborators of a project, which maps to `whiteboard_project_collaborator:read` and `whiteboard_project_collaborator:read:admin`.